Typing "Beta" into the IDE's class search, a developer of a crossword-hint app finds a reply type and a stop-reason type for Claude's pre-release endpoint, yet nothing that looks like the request. He starts to suspect that his dependency is incomplete.

The naming in the Claude API Java SDK explains it. Several types for the beta endpoint, `client.beta().messages()`, begin with `Beta`: `BetaMessage`, `BetaStopReason` and the `BetaTool*` classes. The request type is an exception. It is called `MessageCreateParams`, exactly like its non-beta counterpart, and the package is the only mark that separates the two.

```java
import com.anthropic.models.beta.messages.MessageCreateParams; // no Beta prefix
import com.anthropic.models.beta.messages.BetaMessage;
import com.anthropic.models.beta.messages.BetaStopReason;
```

He should search for the plain name and choose the entry under `com.anthropic.models.beta.messages`. The entry under `com.anthropic.models.messages` belongs to `client.messages()`.